Task 2 of the initiating-coverage skill, found in Anthropic's anthropics/financial-services repository, is Financial Modeling. Within the skill's five-task workflow for equity research initiation reports, this is the step that builds the projection model. It requires a 10-K or access to the company's financials. The output is an Excel file (.xlsx) with 6 tabs, and the skill lists that model as the task's only deliverable.